**The console won't take our bearer token as a credential, so I figured I'd put it in a request header value. Fine?**

Don't do that. Anthropic stores the Claude Desktop configuration that administrators save in the Enterprise Admin Console, both organization-wide and per group, and delivers it to users' apps. Every request header value you save is part of that configuration, so a secret placed in a header would be stored and distributed with it. Keep secrets out of request headers.

The configuration has no field meant for a credential, apart from the client secret of a Google Desktop-app OAuth client. All other credentials belong on users' devices.